An original draft and its compliance redraft sitting side by side in an unlabelled list is, according to Anthropic's Claude for Financial Advisors plugin, how the pre-compliance version gets sent to a prospect by mistake. To prevent that, Claude is instructed to state which file is the one for the prospect. After the review it hands back, attaches or sends only the redrafts of the two prospect-facing documents, `prospect-summary-compliance-redraft.md` for the Prospect Summary and `what-to-expect-compliance-redraft.md` for the What-to-Expect Memo. The instruction is part of the plugin's prospect-intake skill.